Statistical Considerations is Section 9 in the table of contents of Anthropic's clinical-trial-protocol skill, found in the anthropics/healthcare repository. Its subsections are 9.1 Statistical Hypotheses, 9.2 Sample Size Determination, 9.3 Populations for Analyses and 9.4 Statistical Analyses. Within 9.4 there are nine headings: general approach, analysis of the primary efficacy endpoint(s), analysis of the secondary endpoint(s), safety analyses, baseline descriptive statistics, planned interim analyses, sub-group analyses, tabulation of individual participant data, and exploratory analyses.